**Pretty new to MCP. My Claude Opus 4.8 app reaches a couple of servers through the MCP connector. Are there MCP tasks in the move to Claude Opus 5.6?**

There are two. If you use the MCP (Model Context Protocol) connector, pin your MCP tool lists; pinning is a beta feature. Also watch for MCP servers that the API rejects, and rename any server that gets rejected.

Claude Opus 4.8 isn't special here. Both tasks apply when you start from Claude Opus 5.5, 5, 4.8, 4.7, 4.6, 4.5, or 4.1, or from Claude Sonnet 5.5 or Claude Sonnet 5. Try your servers against Claude Opus 5.6 in a development environment before switching production traffic.